scANVI and scVI are the two models that the quick decision tree of the scvi-tools skill, in Anthropic's bio-research plugin, offers for integrating single-cell RNA sequencing (scRNA-seq) data. scANVI is the choice when cell type labels are available, and the tree points to `references/label_transfer.md` for it. scVI is the choice when there are no labels, with `references/scrna_integration.md` as its reference file.